Unchanged text in a redlined Word document keeps its original run identifier when Claude follows the docx skill from Anthropic's November 19, 2025 article on how to create Skills. Claude does this by lifting the `<w:r>` run element out of the original file and reusing it, for example `<w:r w:rsidR="00AB12CD"><w:t> days.</w:t></w:r>`. New tracked changes use a value suggested by the `unpack.py` script when the file is unpacked. The identifier in both cases, held in the `w:rsidR` attribute in that example, is the RSID.